An orchestra's programme booklets are Word files, and Claude updates them by changing the XML inside. The developer's instructions put a single check at the very end. When that check fails after twenty edits, nobody can tell which edit caused the problem.

A script-based validation loop in an Agent Skill catches errors early. The Skill's `SKILL.md`, which Claude reads when the Skill becomes relevant, tells Claude to validate immediately after editing and blocks the next step until the script passes:

```markdown
2. **Validate immediately**: `python ooxml/scripts/validate.py unpacked_dir/`
3. If validation fails:
   - Review the error message carefully
   - Fix the issues in the XML
   - Run validation again
4. **Only proceed when validation passes**
```

Step 3 defines the response to a failure: read the message with care, repair the XML and rerun the validator. Step 4 is the gate, so the booklet is not rebuilt while an error is still outstanding.